**Q: I've maintained a hand-built agent loop for a while, and I assume a new Claude model means reworking the architecture even on Claude Managed Agents. Right?**

Anthropic says otherwise. On Claude Managed Agents, its suite of APIs for building and deploying production agents, a new model release involves three steps: you update your agent to use the new model, rerun your evals, and ship the improvement. The architecture underneath stays untouched. In Managed Agents, an agent is a configuration made up of a model, a prompt, a set of tools, and guardrails, so the model is one part of that configuration. Your concern does fit self-built loops on the API, where Anthropic notes that the scaffolding may need tuning as models evolve.